**Q: People in the Model Context Protocol community keep saying "write a SEP." What is that, and what am I signing up for if I author one?**

SEP stands for Specification Enhancement Proposal. In the Model Context Protocol (MCP) project, it is a design document that specifies a feature or a process and lays out the rationale behind it. Authoring one involves more than drafting text: the author is the person responsible for building consensus around the proposal and for recording dissenting opinions. The SEP process also governs its own evolution. If you want to change how SEPs work, you have to propose that through a Process SEP, the SEP type that covers processes surrounding MCP.